The Helm chart on Kubernetes, a spawn script, and the SDK poller are the three launch methods for running one sandbox per session with Claude Managed Agents self-hosted sandboxes (beta). In this pattern each session, the unit of work that Anthropic enqueues on a `self_hosted` environment, gets a sandbox of its own on your infrastructure. The Helm chart is the choice for Kubernetes clusters. Anthropic's guide "Run one sandbox per session" describes all three.